**Getting better coverage from RAG retrieval**

To widen what a retrieval-augmented generation (RAG) pipeline finds, one user question can run through a meaning-based semantic search and an exact-term lexical search at the same time. The two sets of results are then merged into one more comprehensive set. Running the searches in parallel and merging their output is what Anthropic's Claude with Google Cloud's Vertex AI course calls a hybrid search strategy.